A contractor building a monthly report for a dental-supply distributor asks for "the admin key" so that her script can show which outside services Claude may reach from Slack. Handing over a key that can also make changes gives her far more than the report requires.

In the Claude Tag API, a beta for Claude Enterprise organizations only, those rules are domain entries, which allow or block Claude's requests to named hosts. Reading them takes an Enterprise Admin API key with the `read:claude_tag` scope. A key with `write:claude_tag` can widen Claude's network access: its holder can allow more hosts and delete block entries, no matter who created them. Read-only entries are the exception, since the API can't delete those. The distributor should give the report a key with the read scope and limit the write-scoped key to a few people.